Every night, a real-estate data vendor sends thousands of listings to Claude as a Google Cloud batch prediction job, producing descriptions for its brokerage clients. The vendor is writing up a plan to keep retained prompts and responses in its own Cloud Storage bucket, and the draft says the nightly job is included.

That line has to go. Enterprise Frontier Safeguards (EFS) on Claude models on Google Cloud (Google managed), the beta (Preview) feature that stores retained data in a platform's own project, doesn't cover batch prediction. The nightly job falls outside it.

Other EFS limits apply too, and the vendor should check its remaining workloads against them. It also needs to confirm that the Claude model it calls is covered. Google publishes that list at https://docs.cloud.google.com/gemini/platform/models/partner-models/claude/enterprise-frontier-safeguards.